The Description-Discernment loop takes its name from two of the 4Ds of the AI Fluency Framework, whose other two are Delegation and Diligence. In the Claude Academy course "AI Fluency for educators", participants learn to use this loop to evaluate AI-generated materials and refine them. The standard they measure the materials against is the needs of their own students.